**Where am I supposed to keep secrets for a Claude Managed Agents agent, and what sorts of secrets are supported?**

Put them in a vault. Vaults are the Managed Agents credential store: they hold credentials that Anthropic manages on your behalf, and you attach one to a session with `vault_ids` at creation. Two categories of credential are supported:

- **MCP credentials**, with the types `mcp_oauth` and `static_bearer`, authenticate the agent's connections to MCP (Model Context Protocol) servers.
- **Environment variables**, with the type `environment_variable`, cover services whose clients take their secret from an environment variable. This type is not yet supported on self-hosted sandboxes.

Choose by how the service is reached: through an MCP server, or through a request made from the sandbox.